**Comparing Three Skills in the GovTribe Plugin: Deep Dive, Market Intelligence and Pricing Data**

The GovTribe plugin for Claude has three skills whose descriptions state both when to use them and when not to. All three use the term GovCon, short for government contracting.

| Skill | Intended for | Not to be used for |
|---|---|---|
| govtribe-deep-dive | An evidence-backed deep dive on one GovCon record, agency, vendor, program or jurisdiction | Broad market scans or proposal drafting |
| govtribe-market-intelligence | GovCon market sizing, buyer or vendor analysis, forecasts, recompetes or recurring intelligence | Pursuit-specific capture or proposal drafting |
| govtribe-pricing-data | GovCon labor rates, line items, staffing, pricing models or price-to-win evidence | Broad market research or proposal drafting |

One exclusion is common to all three rows: none of these skills is meant for drafting proposals.

The other exclusions differ. Both govtribe-deep-dive and govtribe-pricing-data are steered away from wide market questions, although the wording varies. The deep-dive description rules out "broad market scans," while the pricing description rules out "broad market research." Market sizing and forecasts belong instead to govtribe-market-intelligence, whose own limit runs the other way, since it is not for capture work tied to a specific pursuit.

Vendors appear in two of the descriptions. The govtribe-deep-dive skill names a vendor as one possible single subject of close examination, and govtribe-market-intelligence lists buyer or vendor analysis among its market-level tasks. Only govtribe-pricing-data names labor rates, line items and staffing.